**Running a text formatter over stored reasoning**

A formatter that tidies every saved string will also touch Claude's `thinking` blocks, trimming or re-wrapping them. Condensing them into a summary or cutting them short has the same consequence. Those blocks need to be exempt, saved and resent byte for byte, because the Claude API rejects altered thinking text on replay with a separate 400 that says "cannot be modified", known as `thinking_modified`.